**Is there just one Claude.ai "sharing" toggle in the activity feed?**

*I assumed a single sharing flag covered all Claude.ai sharing. My script watches `claude_ai_chat_sharing_enabled`. Is that enough?*

No. Anthropic's Compliance API (`GET /v1/compliance/activities`) records these sharing settings under separate `type` values in the `updates` array of a `ClaudeOrganizationSettingsUpdated` activity:

- `claude_ai_integration_sharing_enabled` is the Claude.ai integration sharing setting.
- `claude_ai_chat_sharing_enabled` is the Claude.ai chat sharing setting.
- `claude_ai_chat_external_sharing_enabled` is external chat sharing, which means inviting addresses outside the organization.

All three report optional, nullable booleans in `current_value` and `previous_value`. An entry where external sharing was turned off could look like this:

```json
{
  "type": "claude_ai_chat_external_sharing_enabled",
  "current_value": false,
  "previous_value": true
}
```

A script that matches only the chat sharing type will not match this entry or the integration sharing one.